**Q: We set up GitHub for Claude Tag last quarter, so I figured GitLab works the same way. Where do I find the Claude app to install in GitLab?**

There isn't one. GitHub access for Claude Tag goes through the GitHub App path, while GitLab access follows a different setup with no Claude app to install. You give Claude its own GitLab user (a service account on GitLab Premium or Ultimate, or a regular user on other tiers), add it to the groups or projects Claude should reach, create a personal access token for it, and add that token as a connector in Claude Tag.

The GitLab token authenticates API requests only, so over HTTPS, cloning private projects or pushing to any project fails. To clone a repository into the session workspace, connect it through GitHub.